The Claude Code workspace is the workspace that Anthropic creates automatically when a member of an organization first signs in to Claude Code with a Claude Console account. Archiving it has an organization-wide effect: members can no longer sign in to Claude Code through Console billing. As with any Claude Platform workspace, the archive action can't be undone.